**Why the iMessage and Notes add-ons aren't on the iPhone**

Tom drives a delivery van and does nearly everything on his iPhone. He read that Claude can go through text conversations and write up notes, and he spent his lunch break hunting through his phone for a way to switch that on.

He was looking on the wrong device. "Read and Send iMessages" and "Read and Write Apple Notes" are extensions of Claude for Desktop on a Mac. They are not iPhone integrations, even though they work with Messages and Notes. Claude reads the threads and writes the notes on the computer.

To use them, Tom sits down at his Mac, downloads Claude for Desktop, opens Settings, searches for "Extensions", clicks that result, chooses "Browse extensions" and installs both. From then on, he makes his requests about threads and notes in the desktop app.